**Where each piece of an old coordinator block goes**

Upgrading a Claude Managed Agents (beta) agent from `{"type": "coordinator", "agents": [...]}` is a remapping sent all at once:

- The type changes to `multiagent_20261001`.
- The listed agents move, written in the same entry forms as before, into `subagents.predefined_agents`.
- An advisor (a model the agent consults mid-turn) leaves the list and is written as `advisor: {"type": "enabled", "model": ...}`.
- If you turn on dynamic workflows with `workflows: {"type": "enabled"}`, add a line to the `system` prompt telling the agent when to begin a run.

The complete block, plus that prompt line, goes in a single `agents.update()`.